**The `quote-build` CAM operations in Claude for Manufacturing**

The CAD adapter reference of the Claude for Manufacturing plugin (`cad-adapter.md`, kept in the `design-space-explore` skill) lists five CAM operations that every CAD backend must expose for the `quote-build` CAM path. Create setup takes machine class, stock and work coordinate system, once per `setups` row of the geometry estimate, with stock-to-leave set explicitly. Create operation takes strategy, tool, geometry selection and feeds, in `op_seq` order. `generateToolpath` starts generation. Read toolpath returns points along the path for the geometry check. `getMachiningTime` gives cycle time per operation.